A browser action can start while Claude's response is still streaming, a behavior called early start. With the beta browser toolset and the SDK tool runner, which handles the agentic loop, you turn on streaming and iterate over the yielded streams. TypeScript uses `for await` with `await stream.finalMessage()`, and Python calls `stream.get_final_message()`. The setting paired with `stream` is `runToolsEagerly: true`, or `run_tools_eagerly=True` in Python.

```typescript
const runner = client.beta.messages.toolRunner({
  model: "claude-opus-5-6",
  max_tokens: 1024,
  tools: [browser], // your browser toolset instance
  messages: [{ role: "user", content: "Open example.com" }],
  stream: true,
  runToolsEagerly: true
});
for await (const stream of runner) {
  console.log(await stream.finalMessage());
}
```